The person who set up a campsite-reservation company's agents gave the container stack its own name and added a second YAML file for outbound traffic. His replacement now has to return to the earlier version and wants each command to act on the whole stack.

For a rollback of self-hosted Claude Managed Agents on Docker Compose, two environment variables describe such a customized stack, and both are exported in the terminal that runs Compose commands. `COMPOSE_PROJECT_NAME` carries the custom project name. `COMPOSE_FILE` is needed when the stack uses extra Compose files, and it must list every file, not only the extras. That includes `docker-compose.yml` and any `docker-compose.override.yml`.

```bash
export COMPOSE_FILE=docker-compose.yml:docker-compose.egress.yml
export COMPOSE_PROJECT_NAME=campsite-agents
```

The name `campsite-agents` stands in for whatever project name the stack really has.